Deciding which products members get is one of the product settings that a Claude for Government owner adjusts for everyone in the organization, and this happens on the Config page of the organization admin portal. Seeing how requests, tokens and top users have developed over time across the organization is handled by a different page, Analytics.